System prompt and tool changes during a Claude Sonnet 5.6 migration follow different timing depending on the starting model. The cause is the prefix check, which requires content before a returned thinking block to be unchanged. From Claude Sonnet 5.5 or Haiku 5.5, apply the changes in new conversations, because the check also covers thinking blocks from those models. From Sonnet 5, Sonnet 4.6, Sonnet 4.5, Sonnet 4 or Haiku 4.5, apply them at the switch. In that second group, a conversation that already holds blocks from a model with preserved thinking also needs its failing blocks dropped.